Four Claude Code releases each introduced a per-model region override for Google Cloud's Agent Platform. Version 2.1.280 added the override for Claude Opus 5.5, `VERTEX_REGION_CLAUDE_5_5_OPUS`. Version 2.1.284 followed with `VERTEX_REGION_CLAUDE_5_5_SONNET` for Claude Sonnet 5.5. Claude Haiku 5.5 gained `VERTEX_REGION_CLAUDE_HAIKU_5_5` in v2.1.293, and v2.1.321 brought the environment variable for Claude Fable 5.2, named `VERTEX_REGION_CLAUDE_FABLE_5_2`.